**Q: I seem to remember typing `/logout` in a Claude Code background session and nothing happening. Is it still harmless there?**

No. It used to have no effect in a background session, but Claude Code 2.1.323 changed that. From that release, `/logout` in a background session behaves as it does in a terminal, with three consequences:

- It signs out every session on the computer, not only the one where you typed it.
- It deletes stored MCP logins and plugin secrets.
- It ends the session.

Treat the command as a full sign-out for the machine. Any other Claude Code session running on that computer is signed out along with the background one.